Anthropic's Enterprise AI Transformation Guide for Life Sciences treats skepticism toward AI among scientists, bioinformaticians and regulatory specialists as legitimate. These groups have seen plenty of tools that promised to make their lives easier and instead added burden, and the guide says that history deserves a direct response. It adds that honest engagement builds credibility, because scientists respect leaders who flag the hard parts early instead of overpromising.